`message-threads-2026-08-12` is the beta header for message threads on the Claude API, a beta feature that keeps a conversation on the server for a short time so that later turns carry only new messages. If you build thread requests without the SDK thread helper, send this header on every request of the thread, not only the first. Each request also needs a `thread` field that you add yourself. This manual approach works from cURL, from the CLI, or from an ordinary SDK request. In the Python SDK, the header is passed like this:

```python
betas=["message-threads-2026-08-12"]
```